# Worked example: narrowing stocking stuffers to items you can buy this week

A shopper is using Claude to fill stockings for a family of five and has one week to do it.

**Setting the limit.** The opening message describes each relative and includes a budget of "$15-20 per item." A per-recipient figure such as "$50 per person" works as well. Because the number comes first, Claude filters its suggestions to match, and the shopper avoids great ideas that could not be used.

**Moving from ideas to products.** The wife's list includes a loose leaf tea sampler and rechargeable hand warmers. These still lack prices and availability, so the shopper turns to Web Search, which lets Claude find specific products, check local store availability, and draw on current trends and reviews. (The new Claude experience has no toggle for this; Claude searches when it helps.) Allowing a slightly higher ceiling for these two items, the shopper writes:

> For the loose leaf tea sampler and the rechargeable hand warmers on my wife's list, can you search the web to find specific products under $25 that have good reviews? I'd prefer options I can pick up at stores near me this week, but show me online options too in case I need to order.

The request sets a price cap, a quality bar, a preferred way of getting the items, and a fallback.

**Preparing for the trip.** The list is still sorted by person. The shopper asks Claude to rearrange it by store type, which puts every item from a single store together instead of scattering them across five sections.